# Decision Guide: Where People Stay Involved in Agentic Coding Work

Agentic coding tools differ from basic code completion because they understand broader context and handle multi-step tasks. Anthropic's article "How to scale agentic coding across your engineering organization" says they can plan approaches and work through implementation details with less hand-holding than earlier AI coding assistants. The same article marks several places where human involvement remains, and they can guide planning.

**If the work is migrating an older codebase to a current platform,** expect that a project which might have taken years can move faster. Plan for careful oversight and testing anyway, since the article says both are still required to preserve business logic correctly.

**If the work is incident response,** separate routine incidents from complex problems. SRE and DevOps teams build agents that help diagnose and address common operational issues, and routine incidents can often be handled with less manual intervention. For complex problems, human oversight remains important.

**If the users are product managers or designers,** treat the result as better-informed collaboration across functions. A product manager can explore codebase constraints when writing requirements, and a designer can create a working prototype from a mockup. The article states that this doesn't replace engineering work.

**If there is pressure to deploy before planning is done,** weigh the outcomes that Anthropic reports. Rushed deployments without proper planning encounter resistance, inconsistent results and difficulty demonstrating value, whereas thoughtful deployments bring meaningful improvements in development velocity and engineer satisfaction.